Structured output types are a FastMCP feature described in the Python guide of Anthropic's mcp-builder skill (anthropics/skills repository): a tool on an MCP server can return types beyond strings. With a `TypedDict` return type, FastMCP (the official MCP Python SDK's high-level framework) handles serialization. With a Pydantic `BaseModel` return type, which suits complex validation, the schema is generated automatically. The `TypedDict` form looks like this:

```python
class UserData(TypedDict):
    id: str
    name: str
    email: str

@mcp.tool()
async def get_user_typed(user_id: str) -> UserData:
    return {"id": user_id, "name": "John Doe", "email": "john@example.com"}
```